Before launching a language-tutoring chatbot, a developer writes a setup checklist for a fresh Google Cloud project. Two lines are still blank: whether the team ends up with an account structure on Anthropic's side, and which Google service to switch on.

The entries differ by offering.

Claude Models on Google Cloud (Anthropic managed), where Anthropic operates the Claude API, comes with a new Anthropic organization for the Google Cloud project. The checklist should expect that new organization, and the services to enable are covered in this offering's account setup steps.

Claude Models on Google Cloud (Google managed), where Google operates the Claude models, involves no Anthropic organization at all. Its checklist item is to enable the Agent Platform API on the project, under this service name:

```text
aiplatform.googleapis.com
```

If the tutoring team prefers to have no Anthropic organization, the Google managed offering is the match.